**I inherited a contract with a base agreement and a pile of amendments, and I can't tell which version of one clause governs now. Can the Commercial Counsel plugin help?**

The amendment-history skill in the claude-for-legal Commercial Counsel plugin is meant for this. You invoke it with the relevant file or files:

```
/commercial-legal:amendment-history [file(s)]
```

It works in two ways. It can summarize how a contract has changed across its base agreement and all of its amendments, or it can trace one specific provision to its current controlling language. The second option answers your question about which wording governs. As with every output from the plugin, the result is a draft for attorney review.